**Q: Who is Blank Metal, and what did they say Wondr Health was after?**

Blank Metal is an AI-native engineering firm that helps enterprises take AI from pilot to production. It runs its own operations on Claude before deploying anything for a client. Wondr Health, a digital health company with a weight management program, brought the firm in to build Wonda, its AI coaching layer. Elli Rader, Blank Metal's Chief Revenue Officer, called Wondr "a great service built on strong coaching relationships" and described the goal this way: "They wanted to test how AI could help them scale their programs to serve more people without compromising the coaching quality that makes them who they are."